An environment variable set on the cloud environment is the way to change a setting for a Claude Code cloud session. There is an alternative for sessions that read your repository's `.claude/settings.json`: commit the key to that file. A session reads the file if it started with one repository and none was added since, though some sessions, such as a project's cloud threads, load less of it.